**`handleRTMSMessage`**

`handleRTMSMessage` is the dispatcher in the Zoom plugin's example code for Zoom RTMS (Realtime Media Streams), found in Anthropic's knowledge-work-plugins repository. It receives a WebSocket message that has already been parsed from JSON and switches on `message.type`. Messages of type `'audio'`, `'video'` and `'transcript'` each go to their own handler function.

```javascript
function handleRTMSMessage(message) {
  switch (message.type) {
    case 'audio':
      processAudio(message);
      break;
    case 'video':
      processVideo(message);
      break;
    case 'transcript':
      processTranscript(message);
      break;
  }
}
```